`/v1/agents` and `/v1/environments` are the paths of the Agents API and the Environments API, both of which are beta parts of the Claude API. The Agents API defines agent configurations for Claude Managed Agents, and these configurations are reusable and versioned. The Environments API configures sandbox templates for agent sessions.

```http
POST /v1/agents
GET /v1/agents
POST /v1/environments
GET /v1/environments
```